**I set one of my connector tools to Needs approval, and Claude used it without asking. Isn't that setting supposed to guarantee a prompt?**

Not when the conversation is in **Auto** permission mode. In Auto, Claude keeps working without stopping to ask about each step, and automated safety checks run before it takes most actions. Connector tools set to **Needs approval** can run without asking unless one of those checks flags the action.

You may be in Auto without having picked it, because it can be the default on Pro, Max, Ultra, and Team plans. Check the setting before you start: on web or desktop, the bottom of the message box shows **Manual** or **Auto**, and clicking it lets you switch. Manual makes Claude ask before using new tools or opening new sites.